**Can someone give me a copy-paste curl command for deleting an External Storage on the regular Claude API?**

This command calls the beta Delete External Storage endpoint on `api.anthropic.com`:

```bash
curl https://api.anthropic.com/v1/organizations/external_storage/$EXTERNAL_STORAGE_ID \
    -X DELETE \
    -H 'anthropic-version: 2026-10-21' \
    -H 'anthropic-beta: efs-2026-10-01' \
    -H "Authorization: Bearer $ANTHROPIC_API_KEY"
```

Set `EXTERNAL_STORAGE_ID` to the storage's ID, which starts with `estrg_`, and `ANTHROPIC_API_KEY` to your key, which is sent as a Bearer token. Before running it on `draining` storage, know that a 400 response there can mean an irreversible removal has begun; check `status.removal_started` on the storage afterward. Claude Platform on AWS uses a different host and signs requests differently.